**Telling which developer a telemetry record belongs to**

At a game studio, Wen builds a dashboard of Claude Code use per person and had planned to guess identities from login times. The records already carry the answer.

When an **OTLP endpoint** is set in the Enterprise Admin Console, Claude Code in the terminal puts the computer's user name in every OpenTelemetry record that it sends to that collector, as `process.owner`. A second attribute, `enduser.id`, is included too unless **End-user attribution** is off in the console. Its value is the name from the developer's sign-in to the organization's gateway, its identity provider, or Microsoft Entra ID. Without such a name, it is the email address of the developer's account.

Wen can group the dashboard by `enduser.id` while **End-user attribution** stays on. If an administrator turns it off, the records lose `enduser.id` and keep `process.owner`.